**Q: One of our billing details changed. I figured the Claude Compliance API would show me the new value. Where is it?**

The value is not in the activity. In the feed at `GET /v1/compliance/activities`, `billing_detail_updated` tells you that one of the organization's billing details was changed, but the value itself is not included.

The type covers several kinds of change: a value was set, a value was removed, or a change that Anthropic proposed was accepted or declined. That means a declined proposal produces this activity too.

If the change concerns who receives billing email, look for a different type, `billing_emails_updated`, which records that the organization's billing email recipients were updated.